Two things land at once in a car dealership's chat backend: a finished trade-in valuation and the customer's question about test drives. Claude had ended its turn while the valuation ran.

The valuation is a late result under async tools on the Claude Messages API: a second `tool_result` for a call first answered with `"status": "running"`. Normally both items share one `user` message, and the result comes first:

```json
{
  "role": "user",
  "content": [
    {"type": "tool_result", "tool_use_id": "toolu_01", "content": "Job 9: valuation complete."},
    {"type": "text", "text": "Can I test drive on Saturday?"}
  ]
}
```

Claude Haiku 5.5 is the exception. That model disregards a late result more often when the user's text is in the same message. On Claude Haiku 5.5, send the valuation in a request of its own, and send the customer's question after Claude's response.